**How to create the Pinecone index for a Claude RAG pipeline (Python)**

These steps follow the Claude Cookbook's February 2024 Python notebook on retrieval-augmented generation (RAG) with Pinecone, in which Claude answers questions from records retrieved out of a vector database. The index is the Pinecone structure that will hold embeddings, the vectors that represent each text.

**Step 1. Create the client and choose a location.** `Pinecone` takes your API key, and `ServerlessSpec` names the cloud provider and region where the index is deployed.

```python
from pinecone import Pinecone, ServerlessSpec

pc = Pinecone(api_key=PINECONE_API_KEY)
spec = ServerlessSpec(cloud="aws", region="us-west-2")
```

**Step 2. Create the index only if it is missing.** Collect the existing names from `pc.list_indexes()` and check for `amazon-products`. The dimension is 1024 because the embeddings come from Voyage AI's `voyage-2` model, whose vectors have 1024 dimensions. The metric is `dotproduct`.

**Step 3. Wait, then connect.** Poll `pc.describe_index(index_name).status["ready"]`, sleeping one second between checks, and open the index with `pc.Index`.

```python
import time

index_name = "amazon-products"
existing_indexes = [index_info["name"] for index_info in pc.list_indexes()]

if index_name not in existing_indexes:
    pc.create_index(
        index_name,
        dimension=1024,
        metric="dotproduct",
        spec=spec,
    )
    while not pc.describe_index(index_name).status["ready"]:
        time.sleep(1)

index = pc.Index(index_name)
time.sleep(1)
index.describe_index_stats()
```

**Step 4. Read the statistics.** The last call reports on the index. On a first run, expect `total_vector_count` to be 0, since nothing has been uploaded yet.